Complaints reach Henrik, who supports a remote training company, that some sessions have choppy sound while others have a blurry shared screen. He wants measurements for each kind of stream instead of vague reports.

The company's web app runs on the Zoom Video SDK UI Toolkit, which monitors connection quality through three statistics methods. The ui-toolkit skill of the partner-built Zoom plugin in Anthropic's knowledge-work-plugins repository names them. `subscribeAudioStatisticData()` gives audio quality stats, `subscribeVideoStatisticData()` gives video quality stats, and `subscribeShareStatisticData()` gives share quality stats, where share is the toolkit's screen-sharing feature.

Because there is one method per stream type, Henrik can ask the developers to subscribe to the audio statistics for the sound complaints and to the share statistics for the screen complaints. The skill files quality statistics under its advanced topics.